Agents that send Claude a few changing tokens on each request can still read their cached prefix, provided those tokens come after everything cached. Three runs of a 20-issue triage job on Claude Sonnet 5 (5-minute cache, August 18, 2026) cost $0.55 USD to $0.61 USD this way, $0.59 USD on average, against $4.24 USD when the identical 25-token status line opened the system prompt. Anthropic's re-run produced $0.61 USD versus $4.28 USD. The cheap position is the end of the newest user turn, after the final cache breakpoint.